For a ski resort's snow-report agent, a developer is filling in the variables that each session's container will receive. His shell still has this line from the quickstart stack of self-hosted Claude Managed Agents, and he is about to paste it in:

```bash
export ANTHROPIC_BASE_URL=http://127.0.0.1:8400
```

The value suits the SDK and the `ant` CLI in a terminal on the machine that runs the quickstart stack. It is wrong for a session's container, which can't reach the server at that address, so the `ant beta:worker run` process inside would have no server to talk to.

He should set `ANTHROPIC_BASE_URL` to an address that is reachable from inside the container. Workers on another machine reach the server at the `https` address of the TLS proxy placed in front of it.